**Q: Haiku 5.5 generates tokens more than twice as fast as Sonnet 5.5, so my agent's tasks should finish in under half the time, right?**

Not necessarily. Task time depends on both the rate and the number of tokens, and a smaller Claude model may write more tokens for the same work.

A Claude Cookbook latency eval on the Claude API (November 2, 2026) showed this at medium effort with adaptive thinking. Haiku 5.5 produced 581 tokens per second but wrote 2,492 output tokens per task. Sonnet 5.5 produced 236 per second and wrote 870, while Opus 5.5 produced 153 per second and wrote 856. Output tokens therefore added 4.3s to Haiku 5.5's average task and 3.7s to Sonnet 5.5's. Track output tokens per task alongside generation speed when you compare models.